Your request for a list of Claude Managed Agents session events received its headers and then went quiet. That is not normal, because the listing call never holds the connection to wait for new events. Check whether the URL ends in `/events/stream`, the long-lived streaming path, by mistake. The other likely explanation is a stall on the server side. Report the hang rather than tuning client settings. The call meant to respond immediately is the ordinary paginated `GET /v1/sessions/{id}/events`, controlled by `page` and by `limit`, whose default is 1000.